Moving an integration from the first-party Claude API to access through an AWS account leaves the endpoints as they are. What changes is where requests go, how they authenticate, and how they name a workspace. Requests go to a regional host of the form `aws-external-anthropic.{region}.api.aws`, use AWS-provided authentication, and indicate the target workspace in an `anthropic-workspace-id` header. These three changes separate Claude Platform on AWS requests from first-party ones.